City planning archives tend to be bulky, and a small firm is building a research tool over scanned zoning reports. One scan is 620 MB, most are far smaller, and the whole collection comes to roughly 700 GB. The developer needs to know what can be stored for Claude to read.

The Claude Files API, which holds uploaded files that Messages API requests reference by `file_id`, has two size limits. A single file can be at most 500 MB, and total storage is 1 TB per organization.

The 620 MB scan is over the per-file maximum, so the firm has to split or shrink it before uploading. The 700 GB collection fits under 1 TB, but that total applies to the whole organization, so files uploaded for the firm's other products count toward it too.